**Settings > Privacy > Import after migration**

**Settings > Privacy > Import** is where a Claude Desktop user finishes a migration from a cloud provider to Claude Enterprise. The user clicks **Add instructions** for each set of instructions listed, and clicks **Add to memory**, with memory turned on, until **Notes from Cowork** disappears. **Import…** is for a skill missing from **Plugins** or **Customize > Skills**, whichever the sidebar shows. Notes about how Claude should respond may be left out, so the user adds those to their instructions.